Restricting a Claude agent's searches by domain, or telling it the user's location, is possible in Managed Agents, while limiting its number of searches with `max_uses` is not. Neither `citations` nor `cache_control` is available for search there either. The search ability itself comes automatically, because it is part of the agent toolset and starts enabled when the toolset is added. Domain lists and `user_location` are written on one entry of that toolset, the one named `web_search`.